**Worked example: three workspaces and CMEK on the Claude Platform**

Consider a hypothetical organization with three workspaces on the Claude Platform, called A, B and C. It wants to know how customer-managed encryption keys (CMEK) would apply to them.

*Is the feature released?* Yes. Anthropic announced in the Claude changelog that CMEK is generally available. It is offered to eligible Claude Platform organizations, which can use it to encrypt certain stored data with a key they control. This example assumes that the organization is eligible.

*Which products are in scope?* CMEK covers the Claude API and the Claude Console, and the changelog gives its account type as API.

*What does the organization do first?* It asks its Anthropic account team for access. After that, an admin attaches keys, using either the Claude Console or the Admin API.

Suppose the admin attaches a key to workspace A in the Claude Console, attaches a key to workspace B with the Admin API, and leaves workspace C alone. The result looks like this:

| Workspace | Admin's action | Result |
|---|---|---|
| A | Key attached in the Claude Console | Has a customer-managed key |
| B | Key attached with the Admin API | Has a customer-managed key |
| C | None | Not affected |

Workspace C stays unaffected because keys are attached per workspace, and Anthropic states that workspaces without a key aren't affected. To include C later, the admin would attach a key to it by either of the same two routes.